**A colleague told me the tax ID can only be entered when you first create a Claude Team plan, and we skipped it. Are we stuck without one?**

No, your colleague is mistaken. A Claude Team plan's Tax or VAT ID can be added after signup, and an existing one can be updated, from Billing Settings. The field is in the payment update form, which opens from the "Update" button next to your payment method. One limit applies: the change covers future billing cycles only. Invoices completed before you added the ID can't be updated retroactively to include it.